A grant of `UpdateSession`, an AWS IAM action on Claude Platform on AWS, opens these routes beneath a Claude Managed Agents session:

```text
POST   /v1/sessions/{id}/events
POST   /v1/sessions/{id}/resources
POST   /v1/sessions/{id}/resources/{id}
DELETE /v1/sessions/{id}/resources/{id}
POST   /v1/sessions/{id}/threads/{id}/archive
```

A principal holding the action can post events to the session, call both resource `POST` routes, delete a session resource and archive a thread. AWS CloudTrail records each of these requests as a Data event.